**Q: Which Claude models support async tools?**

At the launch on December 9, 2026, Anthropic made async tools available on Claude Opus 4.8 and newer models. Async tools are the feature that lets your application tell Claude a tool result is coming later, so that Claude can keep working while something like a build or test run finishes. Before adopting them, check that your agent runs on Claude Opus 4.8 or a newer model. Platform matters as well: some platforms offered async tools in both the Messages API and Claude Managed Agents, and others only in the Messages API.